**Q: We're swapping standard Claude Desktop for the offline package of the same version. I've got a few Windows 10 boxes and one machine where a user's profile gives me "access denied". I found no Claude data in the package folders, so I can go ahead, right?**

Not on those devices. When you replace a same-version standard package of Claude Desktop on third-party (3P) with the offline package, both situations are reasons to stop.

A Windows build below 22000, such as Windows 10, rules out removal even if your folder search came up empty. A profile that you can't look in rules it out too, whether access is denied or the user's profile container isn't attached.

In either case, leave the standard package installed and contact your Anthropic representative.